A person on the Free plan has access to it, and so does someone on Pro, Max, or Ultra, as well as users on the Team and Enterprise plans. The product in question is Claude Docs, and those six plans are the ones Anthropic listed for it in the December 2, 2026 update on exporting shared docs.